For maximum performance when rendering Zoom raw video on Linux, the pick is OpenGL, and SDL2 carries the label "Best performance". Among UI toolkits, Qt is the recommended integration and GTK a supported one. Injecting custom media is the job of virtual devices. These labels close the raw data guide for the Linux Video SDK in the Zoom plugin, part of Anthropic's knowledge-work-plugins repository.